**Does archiving a vault in Claude Managed Agents only hide it? I was planning to treat it as a freezer, with the tokens sitting inside until I need them again.**

That plan won't work, because the tokens don't stay. Archiving a vault with `POST /v1/vaults/{id}/archive` cascades to every credential in it, and the stored secrets are purged. What remains is the records, which are retained for auditing and appear in list results when you pass `include_archived=true`. If you subscribe to webhooks, the cascade is visible there too: `vault.archived` fires for the vault, along with a `vault_credential.archived` event for each underlying credential. Future sessions that reference the archived vault fail, while running sessions continue. Vaults are a beta feature that needs the `managed-agents-2026-04-01` header.